**Q: Does a self-hosted Claude Managed Agents server do anything to carry a model's reasoning from one call to the next? Which switch controls it?**

It can send the model's earlier thinking back with each call so that the model keeps its reasoning. The setting to look at is `inference.thinking_binding`, or `CMA_INFERENCE__THINKING_BINDING` in the environment. It decides whether the server sends the `thinking.block_binding` field along with the `thinking-binding-controls-2026-08-01` beta.

The setting is available for the `anthropic` and `bedrock` providers, and for `gateway` when the gateway uses `format: anthropic-messages`. Its default depends on the provider: `true` for `anthropic` and `bedrock`, and `false` for `gateway`.